**Q: The Claude API says `CORS requests are not allowed for this Organization`. Should I generate a new key?**

A new key won't address this, because the message doesn't mean your credential is bad. When an organization or workspace setting blocks a browser request, the Claude API returns a 401 `authentication_error` even though the credential is valid, and the error's message begins with the text you quoted.

Settings that block such cross-origin (CORS) requests include legacy zero data retention (Legacy ZDR) and HIPAA readiness. The block holds even with `anthropic-dangerous-direct-browser-access: true`, and no Claude Console setting overrides it. Call the API from your back end, using a newly created request that doesn't carry the browser's `Origin` header.